**Which setup template an External Storage entry matched**

At activation, External Storage may be found to use the IAM role names of a particular version of Anthropic's setup template. Where no version was recorded, as happens with storage not yet activated and storage not on S3, the value reported is null. The Anthropic Terraform provider exposes the recorded version through `setup_template_version`, an attribute on the items of its `anthropic_beta_external_storages` data source.